SEP-991, the Model Context Protocol proposal created on 2025-07-07, names fragmentation as a risk of adding OAuth Client ID Metadata Documents (HTTPS URLs used as client IDs). MCP authorization was already hard for clients and servers to implement fully, and another branch in the flow could leave fewer developers able to follow the specification, which would hurt compatibility. To offset this, SEP-991 aims to give authorization server and resource server developers a clearer mechanism for trusting redirect URIs and less operational overhead. It depends on that simplicity being clearly better for most people, so that adoption follows.